# Decision Guide: Who Is the Contributor, and May They Grant the License?

These questions follow the Individual Contributor License Agreement (CLA), v2.2, for Anthropic's Claude for Financial Advisors project. The repository's README says the project is not accepting contributions, so this guide explains what the agreement's terms ask of a signer.

**Is a signature needed?** Yes. To clarify the intellectual property license granted with Contributions, meaning original works intentionally submitted for Anthropic's products, Anthropic must hold a signed CLA from each Contributor. The agreement describes this as protection for the Contributor, Anthropic, and Anthropic's users alike, and says the Contributor's rights to use their own Contributions for other purposes do not change.

**Who counts as "You"?** The party making the agreement is the copyright owner, or a legal entity authorized by that owner.

**Is the contributor a legal entity with related entities?** If so, check for control. Entities that control the contributing entity, are controlled by it, or share common control with it are all treated together as one Contributor. Control exists through any one of the following: direct or indirect power to cause an entity's direction or management, by contract or otherwise; ownership of 50% or more of the outstanding shares; or beneficial ownership of the entity.

**Is the signer entitled to grant the license?** Section 4, Legal Entitlement, has every signer represent that they are.

**Does an employer have rights to intellectual property the signer creates, including the Contributions?** In that case the signer represents that one of three conditions holds:

- They have received permission to make Contributions on the employer's behalf.
- The employer has waived such rights for the Contributions to Anthropic.
- The employer has executed a separate Corporate CLA with Anthropic.